Custom batching, a specific call order, or custom error handling all require direct control over how Claude's tool calls run. A developer with those needs processes parallel tool calls manually, executing each `tool_use` block and assembling the results. Most Claude API applications can skip writing that code, because an SDK helper deals with multi-call responses and formats the results for them. That helper is the Tool Runner.